A legal operations analyst hopes to rank extracted contract terms by a number showing how sure the tool was, and finds no such number in the table. The `/tabular-review` skill in the corporate-legal plugin (anthropics/claude-for-legal on GitHub) leaves it out on purpose. It does not produce confidence scores, and its stated view is "A 0.73 is not information." The confidence signal comes from two other things. One is the cell state: `unclear` when something is there but cannot be classified confidently, and `needs_review` when a human must make the call. The other is the verbatim quote stored with each answer. If the quote does not support the value, the skill's instruction is to flag it.